**Entering text and locating the cursor**

Entering a string through the keyboard and finding out where the cursor sits are separate jobs in the computer toolset of the Claude beta Messages API. For the first, the characters go in a `text` string, and the action is `type` (`BetaComputerTypeInput`):

```json
{"type": "tool_use", "id": "example_id-2", "name": "type", "toolset_name": "computer", "input": {"text": "monthly report"}}
```

For the second, the action that obtains the cursor's present (x, y) coordinate in pixels is `cursor_position`, defined by `BetaComputerCursorPositionInput`.